A financial advisor who runs a two-person practice already does much of her writing and thinking in Claude. She wants to work on client portfolios in the same place, with portfolio analytics at hand while she asks questions.

BlackRock Advisor Center is built for that. It is a connector listed in the Claude marketplace on claude.com, with the tagline "Build, analyze, and compare portfolios for advisors." According to the listing, it brings Advisor Center 360° insights and analytics into Claude.

She opens https://claude.com/marketplace/plugins/blackrock-advisor-center-connector and selects "Add to Claude." A first prompt the listing suggests is "Review this client portfolio and tell me what stands out." The analysis is advisor driven: she supplies the questions and client context, and the connector does not provide investment advice, recommend trades, or place them.